The status-report skill in Anthropic's Operations plugin uses a Markdown output template. It begins with a title that names the project or team and the period, followed by a line for author and date:

```markdown
## Status Report: [Project/Team] — [Period]
**Author:** [Name] | **Date:** [Date]
```

Eight headings come next, in this order: Executive Summary, Overall Status, Key Metrics, Accomplishments This Period, In Progress, Risks and Issues, Decisions Needed, and Next Period Priorities.